**Q: I want to self-host a Slack bot built on the Claude Agent SDK. Messages arrive all day. Do I really start a new container for each one?**

No. Continuous traffic calls for the long-running session pattern. You run persistent container instances that serve ongoing work, and one container often hosts multiple SDK processes.

The pattern is best for agents that take autonomous action, serve content, or handle high-volume message streams. Your chat bot, with its constant flow from a platform like Slack, is a typical case. So is an email agent that triages incoming mail and responds to it, or a site builder that hosts an editable site for each user through container ports.

Creating a container per task and destroying it afterward is the ephemeral pattern, which is best for one-off jobs such as translating a document.